Planning a two-stage upgrade, the owner of a crossword-clue generator wants to know at which stage the creativity dial stops working. The first stage is the `anthropic` Python SDK 1.x; a later one is 2.x.

The dial is `temperature`, which shares its fate with `top_p` and `top_k`. Three layers decide it. SDK 1.x drops the three keyword arguments from its signatures, but that says nothing about the Claude API itself. The API version comes next: 1.x sends `2023-06-01`, which still has these parameters, while 2.x sends `2026-10-21`, which rejects all three on every model. Under `2023-06-01` the model has the last word. Claude Sonnet 4.6 accepts them, whereas Opus 4.7 and later return a 400.

So on 1.x with `claude-sonnet-4-6`, a generator that depends on the value can send `extra_body={"temperature": 0.2}`. On `2026-10-21` no model choice preserves it.